# Configuration review: an enterprise-managed server in the MCP Inspector catalog file

A teammate proposed this `oauth` block for one server in the MCP Inspector's catalog file:

```json
"oauth": {
  "enterpriseManaged": true,
  "expectedIssuer": "https://auth.example",
  "skipIssuerMetadataValidation": true
}
```

**On `enterpriseManaged`.** This flag makes the Inspector sign the user in at the enterprise identity provider (IdP), trade that sign-in for a grant called an ID-JAG, and redeem it at the resource authorization server. The ID-JAG's audience is the issuer which that server advertises. The IdP itself is configured in Client Settings, so confirm that it is set there.

**On `expectedIssuer`.** Keep it. Shown in the UI as **Resource AS Expected Issuer**, it confines the client credentials to the named authorization server. Should a different issuer turn up, the Inspector stops before the ID-JAG exchange: no ID-JAG is minted, and no client credential is sent.

**On `skipIssuerMetadataValidation`.** Remove it, because it does nothing here. The Inspector ignores **Skip issuer metadata validation** for a server while an expected issuer is set. The option is meant for a trusted authorization server whose metadata publishes a non-matching issuer. It is a per-server choice that is never enabled automatically, and it loosens metadata discovery alone, leaving the RFC 9207 `iss` check on the authorization response in force.

**On client authentication.** If neither a private key nor a client secret is configured for this server, the Inspector redeems the ID-JAG as a public client. A configured client secret would be used instead. Supplying a **Resource AS Client Private Key** (`oauth.clientPrivateKey`, either a PKCS#8 PEM or a private JWK) takes priority: redemption then uses `private_key_jwt` (RFC 7523) and sends no client secret. The Inspector treats that key as a secret and keeps it in its secret store.